**I thought all of Anthropic's test objects for an EFS bucket lived in one folder. Is that right?**

They can appear in two places, through two different roles. The Amazon S3 Terraform setup for Claude Platform's Enterprise Frontier Safeguards (EFS) grants probes (test objects for setup checks) like this:

- The verify role's `ProbeUnderVerifyPrefix` statement covers `verify/*` and `safeguards-data/verify/*`. It includes `s3:GetObject` and `s3:GetObjectVersion`, so this role can read its probe back.
- The transcripts role, under source identity `anthropic-efs-transcripts-check`, covers only `transcripts/test-setup/*`. It can write the probe, list its versions and delete it, but it has no read permission.

This describes the copy published for review only; customers run only the **Connect storage** dialog box's file.